Tomasz builds the admin panel for a property management company's assistant. Each row in his table stands for one agent session, and he wants four actions per row: open it, change it, remove it and file it away. The assistant runs on the beta Claude Managed Agents API for Amazon Bedrock.

Three of the four actions share one path, built from the session's ID, and the HTTP method decides what happens. Archiving adds an `/archive` suffix:

```
GET    /anthropic/v1/sessions/{session_id}          (Get Session)
POST   /anthropic/v1/sessions/{session_id}          (Update Session)
DELETE /anthropic/v1/sessions/{session_id}          (Delete Session)
POST   /anthropic/v1/sessions/{session_id}/archive  (Archive Session)
```

Updating and archiving are both POST requests, so Tomasz checks that his archive button sends to the path ending in `/archive`, while the edit button posts to the plain session path.